**Error: `fallback_credit_token: Input should be a valid string`**

This 400 `invalid_request_error` means that the request passed `fallback_credit_token` as an object and lacked the `fallback-credit-2026-07-01` beta.

```text
fallback_credit_token: Input should be a valid string
```

The field carries the token for fallback credit, a beta feature that lets a refused Claude request be retried on another model without paying to cache the conversation twice. One fix is to send the `fallback-credit-2026-07-01` beta with the request. The other is to pass the token as a string.